A GKE Agent Sandbox add-on whose schema cannot store `networkPolicyManagement` is caught when you verify a Claude Managed Agents sandbox install, because the check fails. GKE needs two extra flags, `-claim-mode direct` and `-api-version auto`, which `eks` and `generic` clusters omit. All platforms skip the network probe for as long as that probe does not exist. The GKE form of the `preflight` command is:

```sh
ANTHROPIC_ENVIRONMENT_KEY="$KEY" ANTHROPIC_ENVIRONMENT_ID="$ENV_ID" ANTHROPIC_BASE_URL="$BASE_URL" \
  cma-dispatcher preflight -namespace cma -skip-network-probe -claim-mode direct -api-version auto
```